The eval-audit-and-sweep skill is an example exercise written for the "Picking the Right Model" workshop at Anthropic's Code with Claude conference. It lives in the rightmodel folder of the GitHub repository anthropics/cwc-workshops, with its entrypoint file at `.claude/skills/eval-audit-and-sweep/SKILL.md` inside that folder. The folder's README labels its contents as workshop materials that are not maintained and are not accepting contributions.